A CI pipeline for an invoice-processing service calls the Claude API through the Anthropic CLI, `ant`. When a call fails, the log fills with the whole error body, and the developer wants something shorter and easier to scan.

Two global flags shape error responses. `--format-error` works like `--format`, which picks the output format, and `--transform-error` works like `--transform`, which applies a GJSON path (a field-selection expression). Both act on error responses.

```sh
ant beta:agents retrieve --agent-id agent_01... --format-error yaml
```

If this beta call fails, the error prints as YAML. To log a single field, he passes its GJSON path to `--transform-error`. From `ant` 2.7.0 on, adding `-r` (`--raw-output`) also removes the quotes from a string picked with `--transform-error`, so the pipeline needs that version or later to rely on it.